# Five ways a Claude Code plugin loads, and how `claude plugin list` shows them

The shell command `claude plugin list [options]` shows installed Claude Code plugins with their version, scope, and status. It produces human-readable text by default and JSON when given `--json`. Two further flags, `--available` and `--data-size`, do nothing unless `--json` accompanies them.

Both formats record how each plugin loads. The text output sorts plugins under headings, while the JSON output encodes the origin in the suffix of the `id` field.

| How the plugin loads | Heading in text output | `id` in JSON |
| :- | :- | :- |
| Installed from a marketplace | `Installed plugins:` | `name@marketplace` |
| Loaded by a flag in the same command | `Session-only plugins (--plugin-dir / --plugin-url):` | `name@inline` |
| Found in a skills directory | `Skills-directory plugins (.claude/skills/*):` | `name@skills-dir` |
| Synced from your claude.ai account | `Synced from claude.ai` | `name@synced` |
| Built into Claude Code | `Built-in plugins:` | `name@builtin` |

The `Built-in plugins:` group requires Claude Code v2.1.332 or later.

Session-only plugins come with a condition. They show up when `--plugin-dir` or `--plugin-url` loads them in the same command that asks for the list:

```bash
claude --plugin-dir ./my-plugin plugin list
```

Here the plugin in `./my-plugin` appears under the session-only heading. Adding `--json` to that command would give it an `id` ending in `@inline`, which tells a script that the plugin came from a flag and not from a marketplace.